With the computer toolset (`computer_toolset_20260801`), the Claude API's current form of computer use, each requested desktop action arrives as its own `tool_use` block. Two fields tell an agent loop what to do with it:

```json
"name": "left_click",
"toolset_name": "computer"
```

`name` holds the member tool to run, for example `screenshot`, `left_click`, `type` or `zoom`. `toolset_name` shows that the block belongs to the computer toolset. One turn often contains several such blocks, so the loop has to process all of them.